"Code execution" is the Claude.ai setting to check when an individual user tries to upload a skill such as `instrument-data-to-allotrope` and cannot see skills or the Add option. Search Settings for "Code execution" and make sure it is on. Users on a Team or Enterprise plan should contact their team admin about it.